A range that you added a few minutes ago may not be in effect yet, and neither may a removal. In Claude Platform and Claude Enterprise organizations, allow as much as 15 minutes for a saved edit to apply. Claude Enterprise owners should expect a possible extra delay for Remote Tools, for the Office add-ins, and for any connection that was open before the edit. These timings belong to IP allowlisting, the beta feature that checks a covered request's public IP address against the organization's list.